Choosing a model outside the 4.x line for an app that triggers its own conversation summaries leaves options in five families. Mythos contributes `claude-mythos-preview`, `claude-mythos-5`, `claude-mythos-5-1` and `claude-mythos-5-2`. Fable adds `claude-fable-5`, `claude-fable-5-1` and `claude-fable-5-2`. Sonnet and Opus bring three apiece: `claude-sonnet-5`, `claude-sonnet-5-5`, `claude-sonnet-5-6`, `claude-opus-5`, `claude-opus-5-5` and `claude-opus-5-6`. Haiku has one, `claude-haiku-5-5`. All work with on-demand compaction, the Claude API beta under `compact-2026-09-04`.